**Q: What's the Open Agent Safety Platform, and is Anthropic involved?**

A: NVIDIA announced the Open Agent Safety Platform on September 28, 2026. It is an open software platform and reference system design for strengthening AI security. Anthropic is involved as a collaborator: in a post dated the same day, it said it had worked with NVIDIA to bring additional layers of security and control to the agent stack. That post centers on two pieces that customers can use together. One is Claude Managed Agents, Anthropic's suite of APIs for building and deploying agents. The other is NVIDIA OpenShell, open source software designed to control what an agent can execute and reach while it works.